**Questions and answers: stepping in Ruby versus running to the end in C#**

The tool runner is a beta SDK helper for the Claude API that executes tools and manages the conversation. Ruby and C# give different amounts of access to what happens between turns.

*How does a C# program set up and run a tool?*
It creates a `BetaRunnableTool` with `Name`, `Definition` and `Run`. The `Definition` is a `BetaTool` holding `Name`, `Description` and `InputSchema`. `Run` has the form `async (toolUse, cancellationToken) => ...` and takes its arguments from `toolUse.Input`. The call `client.Beta.Messages.ToolRunner(new MessageCreateParams { ... }, [tool])` creates the runner, and `await runner.RunUntilDoneAsync()` drives it.

*Where does C# code see a tool failure?*
It sees it inside `Run`, since the runner has no hook for inspecting the result before sending. Catch the exception, log it there if needed, and throw `BetaToolError` with the message Claude should receive.

*Does Ruby have a method that returns tool results?*
No. After `runner.next_message` returns, though, the turn's tools have finished and their results sit at `runner.params[:messages].last` as a user-role message, waiting for the next request.

*How does Ruby code detect an error there?*
It loops on `message = runner.next_message` and breaks if the value is nil. It checks that the last entry's `:role` equals `:user` and that `:content` is an Array. Then it tests each block:

```ruby
if block[:type] == :tool_result && block[:is_error]
  raise "Tool failed: #{block[:content]}"
end
```

*Must the Ruby loop stop on an error?*
Raising stops it, but logging and carrying on is the other option and lets Claude respond to the error. Normal exit comes when `message.stop_reason != :tool_use`.